**Can I assume workflow phases run strictly in the listed order?**

*Every Claude Managed Agents run I've watched goes through `phases` one by one. I'd like to just keep an index and increment it.*

That's the behavior you see, but the API doesn't guarantee it. In Claude Managed Agents (beta), the phases (named stages) of a workflow run execute one at a time, in the order of the `phases` list from `workflow_run.created`, each at most once. Because there's no guarantee, your client should handle:

- More than one phase open at the same time.
- A phase that isn't in `phases`.
- A listed phase that never starts, even in a run that completes.

Track phases by `workflow_run_phase_id` instead of an index, and match ends to starts with `phase_started_id`.